Notes left by a departed contractor say that desktop automation costs "about 735 tokens per tool plus just under 500." The new developer at a print shop is rebuilding the job-queue agent on the newer toolset and wonders whether to reuse those numbers.

They belong to earlier versions of Claude's computer use tool. For `computer_20251124` and `computer_20250124`, the system prompt overhead is 466–499 tokens, and each tool definition takes about 735 input tokens, a figure measured with `computer_20250124`. Neither number applies to `computer_toolset_20260801`.

For the rebuilt agent, declaring `computer_toolset_20260801` with default members adds about 4,500 input tokens, which covers the member tool definitions and the tool use system prompt together. He should keep the contractor's figures only for requests that still declare one of the two earlier versions.